**My log parser pulls the missing ID out of Compliance API 404 messages. It works for organizations but finds nothing for roles and groups. Am I reading the wrong field?**

The field is right, but the ID isn't there. On Anthropic's Compliance API, only the organization message names its `org_uuid`; the other two are generic: `Role not found.` and `Group not found.` Log the `role_id` or `group_id` from your request path instead.

All three responses are a 404 with type `not_found_error`. They occur when the path ID does not exist or no longer belongs to a tree that the calling key can read. Roles and groups can be deleted, and organizations can be unlinked from the parent tree. Branch on status code and `error.type`, because message wording might change.